Fatima's nightly job at a furniture retailer lost its network connection right after it asked to take a service account out of a workspace. She cannot tell whether the request went through, and she wonders whether sending it a second time would change anything further. The job calls the Claude API's Delete Service Account Workspace Member endpoint:

```
DELETE /v1/organizations/workspaces/{workspace_id}/service_accounts/{service_account_id}
```

Removal through this endpoint is idempotent, which means that repeating the same request has the same effect as sending it once. Fatima can resend the request with the same workspace ID and service account ID. The retry needs the same kind of credential as the first attempt: an OAuth access token with the `org:admin` scope, since Admin API keys are not accepted.